**Q: I switched to Auto mode in Claude Desktop on my Mac, and Claude saved a skill and set up a scheduled task without asking me. It used to pop up a confirmation. Is that expected?**

That is how Auto mode works in the Claude tab of Claude Desktop on 3P on macOS and Linux. A safety classifier, not a prompt, decides whether three of Claude's own actions go ahead:

- saving a skill
- opening a folder by its path
- creating, changing, or deleting a scheduled task

A scheduled run is treated more cautiously: it still asks before it creates, changes, or deletes a scheduled task. The `"ask"` and `"blocked"` tool policies that your organization sets in `toolPolicy` also still apply in Auto mode.